Developers upgrading to the Anthropic API version announced alongside Python SDK 2.0.0 and ant CLI 2.0.0 have a migration guide that takes them through the process. Anthropic's changelog pointed to that guide in an entry that also introduced new major versions of the client SDKs and of the ant command-line interface. The API version that the entry announced as out is 2026-10-21.